**Finding slow, failing or oversized tool calls in Claude Code**

To learn how long each tool ran in Claude Code, whether it succeeded, and how many bytes went in and came out, query the OpenTelemetry event logged after a tool finishes. Execution time is in `duration_ms` (milliseconds). The outcome is in `success`, a string that reads `"true"` or `"false"`. Byte counts are in `tool_input_size_bytes` (measured on the JSON-serialized input) and `tool_result_size_bytes`. Group the results by `tool_name`, and for MCP tools look at `mcp_server_scope` too. All of these sit on `claude_code.tool_result`, whose `event.name` is `"tool_result"`. Rejected calls never show up there.